# Questions new users ask about Claude Code cloud scheduled tasks

Cloud scheduled tasks, formerly routines, run a saved Claude Code prompt in the cloud on a schedule, an API call or a GitHub event. They are a research preview on Pro, Max, Ultra, Team and Enterprise plans.

**I got a full page called New scheduled task. Where do I pick the repository?**
Use the **Instructions** box, which holds the prompt along with the model, effort level (when the model offers one), repositories and environment. The page's other fields are **Name**, **Select a trigger** (**Schedule**, **GitHub event** or **API**, with **Add another trigger** for more) and **Connectors**.

**Do I have to add my connectors?**
No. All connected connectors start out included, and you remove the ones the task doesn't need.

**I allowed `RemoteTrigger`. Why does `/schedule` still ask permission?**
`RemoteTrigger` is the tool behind `/schedule`, the CLI command for these tasks. An interactive session in Manual mode prompts before Claude saves, changes or runs a scheduled task regardless of that allow rule. Auto mode ends the prompts, but a classifier model then allows or blocks most actions in your place.

**Which time zone does a cron expression use?**
Five fields alone mean UTC, so `0 9 * * 1-5` is 9:00 AM UTC on weekdays. If the field starts with a `CRON_TZ=` prefix, keep it and write hours in that zone, or delete it and write them in UTC.

**My task's API token leaked. What now?**
The token can trigger only its own task. Open the **Edit scheduled task** dialog and find the API trigger's panel. **Regenerate** stops the old token and shows a new one once. **Delete token**, the trash icon beside it, turns off API access and removes the trigger. Either action applies immediately.